A textile mill's network standard says that traffic between machines must be encrypted. The developer linking Claude to the loom-maintenance tools copied a forwarding address beginning with `http://` and considered the job done, since the link from Anthropic is encrypted.

That encryption ends earlier than assumed. In an MCP tunnel for Claude Enterprise, the TLS session runs from Anthropic to the proxy. The proxy decrypts each request and then forwards it along a route to the MCP server. With an `http://` route, that final hop is unencrypted, so the request moves between the two machines in readable form.

When a network needs encryption past the proxy, use an `https://` route. Changing the scheme is not the whole task: `https://` routes need a CA (certificate authority) setting in the proxy settings, which the developer has to add as well.